**Changing the target: selection, constraint and approval**

Changing the target, or retargeting, is what `/claude-api hillclimb` offers once the original goal for a Claude-powered app has plateaued. The candidate is the untried guardrail metric or perf field with the most headroom. Another round points the analyzer, the subagent that reads failures, at that metric under the constraint of not regressing what was already won. The user must approve first, because they set the goal and may consider it done. The loop ends when no metric has obvious room, or it reports the best result so far and asks.